**Q: We spend days pulling together pitchbooks before client meetings. Which of Anthropic's ready-made finance agents is aimed at that, and what does it cover?**

Pitch builder is the one. It belongs to the research and client coverage group of Anthropic's ten pre-built finance agent reference architectures, which are templates that package the skills, tools, and data connections for a given workflow. Pitch builder does three things: it creates target lists, it runs comparables, and it drafts pitchbooks for client meetings. A firm can customize the template to its modeling standards, data sources, and review steps. Anthropic's guide for the financial industry says analysts review, iterate on, and approve the agent's outputs before anything moves downstream.